# Design note: rolling out the Claude Code JetBrains plugin to a team

This note records what a team lead should settle before developers adopt Claude Code, Anthropic's command-line coding tool, inside their JetBrains IDEs.

**Accounts.** No API keys need to be handed out. Each developer signs in with a Claude Console account or a paid Claude subscription, which can be Pro, Max, Ultra, Team or Enterprise. The login prompt appears the first time a developer runs `claude`.

**Distribution channel.** The plugin comes from the JetBrains Marketplace, and the IDE must be restarted after installation. Anyone reviewing the channel should know the division of responsibility: Anthropic submits the Claude Code plugin for publication, while the Marketplace itself is third-party software that Anthropic does not endorse, maintain or audit.

**Install location.** Developers who use JetBrains Remote Development must put the plugin on the remote host, using **Settings → Plugin (Host)**, and not on the local client machine.

**Updates.** Plugin options live under **Settings → Tools → Claude Code [Beta]**. With **Enable automatic updates** turned on, the plugin looks for updates and installs them automatically. An installed update takes effect on restart.

**Notifications.** The general settings also offer **Suppress notification for when Claude Command is not found**. Turning it on skips the notifications that appear when the Claude command can't be located.